While building an internal dashboard, a backend developer at a travel startup has already worked out how to label each line of her company's Claude spending report. Her remaining question is which part of a line tells her how much money it stands for.

The answer is the `BetaAnalyticsCostMetrics` object. In the Claude API's beta organization analytics cost endpoint, `GET /v1/organizations/analytics/cost`, this object represents the cost of one row. The endpoint, "Get Cost By Dimension", reports cost in USD across a date range, broken out by dimension.

Two objects divide the work of describing a row. `BetaAnalyticsCostGroup` carries the dimension values the row is broken out by, including `cost_type` and `token_type`, while `BetaAnalyticsCostMetrics` carries what that row cost. She maps the first to her dashboard's labels and the second to its money column.